A developer running a contract-summarizing tool is about to overwrite the policy on an AWS KMS key. That key already protects the tool's data on Claude Platform, and she wants the data to stay readable.

With customer-managed encryption keys (CMEK), a replacement policy on such a key needs this statement so Anthropic can still decrypt the existing data:

```json
{
  "Sid": "AllowAnthropicCMEKDecryptExistingData",
  "Effect": "Allow",
  "Principal": {
    "AWS": "arn:aws:iam::915198916910:role/anthropic-cmek-client-us"
  },
  "Action": "kms:Decrypt",
  "Resource": "*",
  "Condition": {
    "StringEquals": {
      "kms:EncryptionContext:anthropic:compartment_uuid": ["<COMPARTMENT_UUID>"]
    }
  }
}
```

The statement allows `kms:Decrypt` for Anthropic's role, limited by the `StringEquals` condition. In that condition's array she lists the compartment ID of every workspace the key is or was attached to. Past attachments count, so a list drawn only from today's workspaces can be incomplete.